"If something goes wrong, act fast" is the advice that Claude Academy's AI Fluency for Small Businesses course gives for problems that arise when sharing business data with an AI tool. It involves two actions: delete the conversation, and request data deletion. This takeaway sits alongside preventive habits from the same lesson, such as removing identifying details before data is shared.